Shutting down a Zoom Contact Center channel properly involves ending the channel session and releasing the service resources cleanly. An integration on iOS should also forward the app's lifecycle callbacks. Both recommendations belong to the cleanup step of the Contact Center iOS 5-Minute Preflight Runbook, the checklist that the partner-built Zoom plugin in anthropics/knowledge-work-plugins suggests using before deep debugging.